**Chat history in Claude for Google Workspace**

Chat history in Claude for Google Workspace, the beta Claude sidebar for Google Docs, Sheets, and Slides, is stored locally in your browser and kept separately for each file. Reopening Claude in the same file brings the conversations back. The history does not sync across devices or browsers, and a copy of the file begins with no history. To delete it, use Settings in the sidebar.